Each franchise of a car-wash chain has its own scheduling agent with its own notes. The platform engineer plans to launch a memory cleanup for every location at midnight and wonders how many such jobs she may start, and whom to ask if it is not enough.

These jobs are dreams in Claude Managed Agents: asynchronous runs that read a memory store and past session transcripts and produce a reorganized store. While dreams are in research preview, creating them is subject to the default rate limits. Higher limits are requested by contacting support at https://support.claude.com. Her midnight script's calls to `client.beta.dreams.create` in the Python SDK fall under those defaults, so if the number of locations calls for more, she contacts support before scheduling the batch.